**I just sent a POST to create a workspace through the Claude API. What comes back, and how do I know it's the right kind of object?**

A call to the Create Workspace endpoint, `POST /v1/organizations/workspaces`, returns a `BetaWorkspace` object describing the Workspace you made. To confirm the kind of object, check `type`: for Workspaces it is always the string `"workspace"`.

The same object carries the basic identifying details. `id` is the Workspace's ID, `name` is its name, and `display_color` is the hex color code that represents the Workspace in the Anthropic Console. All three come back as strings. Note that `display_color` is optional in the request body, yet in the returned `BetaWorkspace` it is a plain string field.